To give an agent both access to an external system and the procedural knowledge for using it, a developer pairs a Model Context Protocol (MCP) server, which supplies tools and data, with skills, which supply the know-how. Anthropic identifies two general patterns for this pairing. The first packages everything in one bundle, a plugin. The second has the provider deliver the skill with its server, a pattern Anthropic titles "Distribute skills from an MCP server."